**Q: For bugs I normally have Claude write the fix and then add a test afterward. Is there a better order?**

Reverse it. Claude Academy's AI-native SDLC playbook has you write the failing test first:

1. Ask Claude to reproduce the bug as a test.
2. Have it run the test and confirm that it fails for the reason you expect.
3. Commit that test.
4. Only then ask Claude to make the test pass without editing it.

Enforce the last restriction with a hook, an automated control on the agent's actions, that blocks edits to test files during the fix. The order matters because of what it proves. A test that existed before the fix, and that the agent couldn't rewrite, is proof that the bug is gone.